Comparing a newly reported quarter with earlier results and expectations takes several baselines. Quarter-over-quarter change needs the previous quarter's results, and year-over-year change needs the same quarter last year, 4 quarters back. Expectations come from consensus estimates and, if the company was covered before, from the estimates in the last earnings update or initiation report. The earnings-analysis skill of the earnings-reviewer plugin, published in Anthropic's financial-services GitHub repository, groups these four items under the label reference materials.